A pull request comment or webhook payload relayed into a Claude Code conversation doesn't launch a dynamic workflow (a multi-subagent script) just by containing the trigger keyword. The same holds for scheduled task prompts, prompts given with `-p`, and Agent SDK prompts that aren't marked as human input. What counts is text a person typed: at the interactive prompt, in Remote Control, or in an IDE extension's panel. An Agent SDK application qualifies keyboard input by setting its `origin` to `{ kind: "human" }`. The keyword governed by this rule is `ultracode`.